Someone using Claude for Manufacturing might ask "why don't these numbers match," or say "join production to the ERP," "build the dataset," "consolidate the exports" or "pull the data together." Each of these requests points to the same skill, and that skill is also supposed to run ahead of any reporting or quoting skill. In Anthropic's plugin it is called `data-consolidate`, and it merges the plant's sources into a single working dataset.